To add pre-built Zoom video chat to a web project managed with npm, a developer runs one install command and writes two imports, one for the script and one for the CSS. These steps set up the Zoom Video SDK UI Toolkit.

```bash
npm install @zoom/videosdk-zoom-ui-toolkit --save
```

```javascript
import uitoolkit from "@zoom/videosdk-zoom-ui-toolkit";
import "@zoom/videosdk-ui-toolkit/dist/videosdk-zoom-ui-toolkit.css";
```

As written in the Zoom plugin of Anthropic's knowledge-work-plugins repository, the stylesheet path begins with `@zoom/videosdk-ui-toolkit`, while the installed and imported package is named `@zoom/videosdk-zoom-ui-toolkit`.